**I'd rather not hardcode beta strings. Does the Go SDK have a constant for the Claude API feature that removes stale tool output, and which edit goes with it?**

It does. The feature is context editing, which is in beta, and the constant is `anthropic.AnthropicBetaContextManagement2025_06_27`. The edit that clears old tool results is `anthropic.BetaClearToolUses20250919EditParam`, which you place in the `OfClearToolUses20250919` field of an entry in `ContextManagement.Edits`. Both settings belong on `anthropic.BetaMessageNewParams`:

```go
Betas: []anthropic.AnthropicBeta{anthropic.AnthropicBetaContextManagement2025_06_27},
ContextManagement: anthropic.BetaContextManagementConfigParam{
    Edits: []anthropic.BetaContextManagementConfigEditUnionParam{
        {OfClearToolUses20250919: &anthropic.BetaClearToolUses20250919EditParam{ /* ... */ }},
    },
},
```

Inside the edit you can set `Trigger`, `Keep` and `ClearAtLeast`. Send the request with `client.Beta.Messages.New`. The compaction beta, `compact-2026-01-12`, is not the one this edit needs.